**Inventory-planner skill: one-week spikes**

The inventory-planner skill in Anthropic's small-business plugin warns against ordering into a one-week spike. One bulk order makes an ordinary item look like a runaway for seven days, and sizing 60 days of cover (stock to last 60 days) on that rate leaves the owner with a pallet to look at for a year. When the 7-day sales rate far exceeds the 28-day rate and the orders reveal one large sale, the skill has Claude call it a job rather than a trend, size on the 28-day rate, and note it in case that customer comes back.